A paralegal on an in-house legal team has been asking colleagues for screenshots of their Claude Enterprise chats to review. The images lose context and metadata, and uploaded files arrive separately or never.

RelativityOne replaces that routine. It lets legal, compliance, and security teams collect Claude Enterprise data directly from Claude through the Claude Compliance API, including prompt and response data such as chats, uploaded files, and projects. What it collects is automatically mapped, preserved, and processed into a reviewable format, including normalization into Relativity Short Message Format (RSMF). Reviewers analyze conversations with full context while keeping the metadata and transparency required for defensibility.

The Primary Owner, and no one else, enables the Compliance API from Organization settings > API. With an access key created, the team follows the RelativityOne setup guide. For Claude Platform, the API does not supply prompts or model responses.